**Q: An agent view row says `possibly low memory — free some up and retry`. What does that mean?**

The background session's process exited before it finished starting, on a host that was low on memory. Claude Code v2.1.199 began showing this message in the row status for that case, where earlier versions gave only the bare exit reason.

Do what the message suggests: free some memory on the machine and try again. Agent view, opened with `claude agents`, runs its sessions on your machine and lists each background session as a row with its latest status. The feature is in research preview.